**User-created skills and the Create skills capability in Claude**

User-created skills is a setting that an organization owner on a Claude Team or Enterprise plan can turn off, which removes the option for users to create or upload a skill (a package of workflows and knowledge for Claude). On Enterprise plans with custom roles, the option can also be missing because your role doesn't include the Create skills capability. You can still enable and use skills your owner has provisioned. Contact the owner if you need to create your own.